Starting a meeting from the React Native wrapper of the Zoom Meeting SDK takes two mandatory values, one in `zoomAccessToken` and one in `userName`. Fields that can be left out include `inviteContactId`, `vanityID` and `meetingNumber`. These are the start config highlights given by the Zoom plugin in Anthropic's knowledge-work-plugins repository, and the method that accepts them is `startMeeting`.

```ts
// Required: userName, zoomAccessToken
startMeeting(config): Promise<number>
```